The admin for a news-monitoring product has moved the team to its own encryption key and is searching the Claude Console for a switch to stop members from sending ratings and comments. He can't find one and assumes it is hidden behind a permission.

No such switch exists. Claude Console feedback consists of the ratings and comments that members choose to send with the **Feedback** option, and no setting turns it off. With customer-managed encryption keys (CMEK) on Claude Platform, this feedback is still encrypted with Anthropic's key. Because sending it is each member's choice, the admin can tell the team that whatever they write in a Feedback comment falls outside the company's key, so they can decide what to include before they send it.